`AddToolParams`, a method of the Anthropic Go SDK tool runner, sends a tool definition to Claude exactly as given. It is intended for server tools such as web search and needs the `inline-tools-2026-09-15` beta in `Betas`.

```go
runner.AddToolParams(anthropic.BetaToolUnionParam{
	OfWebSearchTool20250305: &anthropic.BetaWebSearchTool20250305Param{MaxUses: anthropic.Int(3)},
})
```

A client tool added with this method is never executed by the runner. A call to it receives the same "not found" error result as a call to an unknown tool, and any tool the runner had been running under that name stops running straight away.